Helping foundations "engage more thoughtfully, understand more deeply, and better align their work with the needs of partners at the frontlines of social change" is a kind of practice that AI systems like Claude can support, in the view of Patrick J. McGovern Foundation President Vilas Dhar. He set this against philanthropy's record of facing complex decisions with technology unfit for the purpose. His early example of the new practice was Grant Guardian, the foundation's financial review tool.